**Own lists of a `predefined_agents` agent are fixed at session creation**

`predefined_agents`, the list inside `subagents`, names agents that take part in a Claude Managed Agents (beta) multiagent session. Each listed agent's own `allowed_domains` and `blocked_domains` come from its agent definition as it stood when the session was created. Updating the session's tools later does not rewrite them. The listed agent's threads still apply the session agent's new lists from their next turn, but they apply those lists together with the listed agent's unchanged ones.